**My exploration keeps blowing out the context window. One tool call dumps a huge result. How do I handle it?**

The evaluation guide in Anthropic's mcp-builder skill warns about exactly this: some MCP tools may return so much data that you run out of context. For the read-only exploration step it gives three remedies. Keep tool calls incremental, small and targeted. Use the `limit` parameter in all tool call requests to hold results to fewer than 10. And use pagination to move through larger result sets a page at a time. These apply while you are inspecting content through the MCP server to find material for your evaluation questions.